The ClickUp connector for Claude, which links AI agents like Claude to a ClickUp workspace, lists 24 tools in the Claude marketplace. Every tool name begins with the prefix `clickup_`, as in `clickup_search` and `clickup_create_task`. Together the tools cover search, workspace hierarchy, tasks, comments, file attachments, bulk task operations, time tracking, lists, folders and tags.